Deciding how information from one's own calendar, drive or other connected tool reaches a Slack channel is left to its owner. One option is to check every response ahead of the channel, which is called review mode. The other lets responses go out without a check, except when Claude judges that the content is sensitive and needs the owner's look, which is called auto mode. Both apply to personal connectors in Claude Tag (beta).